`Thinking` is a field of `anthropic.MessageNewParams` in the Anthropic Go SDK for the Claude API. Setting it enables Claude's internal reasoning for the request. The response content then holds one or more `ThinkingBlock` items, placed ahead of the final `TextBlock` that carries the answer. This request sets the field to adaptive thinking:

```go
adaptive := anthropic.ThinkingConfigAdaptiveParam{Display: anthropic.ThinkingConfigAdaptiveDisplaySummarized}
params := anthropic.MessageNewParams{
    Model:     "claude-opus-5-6",
    MaxTokens: 16000,
    Thinking:  anthropic.ThinkingConfigParamUnion{OfAdaptive: &adaptive},
    Messages: []anthropic.MessageParam{
        anthropic.NewUserMessage(anthropic.NewTextBlock("How many r's in strawberry?")),
    },
}
```